A consultant has taken over a client's search advertising from a previous agency. Before changing anything, she wants a structured review that shows what is in good shape and what is not.

The Google Ads by Markifact plugin, made by Markifact and listed in the Claude marketplace, has a skill for this named `google-ads-audit`. It runs a full Google Ads audit through Markifact, and it is meant to be used when the user asks to audit a Google Ads account. The consultant's step is therefore to ask for an audit of the client's account.

The skill scores 52 Google Ads audit checks. Each check receives one of three results: Pass, Evaluate or Fail. The checks span several areas, and account settings is one of them.